# Decision guide: choosing a `Who can tag Claude` option

One setting determines who may use Claude Tag, the Claude that works in Slack for Team and Enterprise organizations. It governs channels and direct messages (DMs) alike. To change it, open the Claude Tag page in claude.ai's Organization settings, click `Edit` on the `Who can tag Claude` row, pick an option, and click `Save`.

## Keep the default for the widest reach

`Anyone in your connected Slack workspaces` suits a team where people without Claude accounts should be able to ask for help.

- **Channels:** anyone in the workspace can use Claude Tag, with or without a Claude account.
- **Slack Connect channels:** where Claude Tag answers in one, the other company's people can use it as well.
- **One-to-one DMs:** a person who hasn't connected a Claude account, other than a Slack guest, can DM Claude Tag for a limited time on your organization's bill. Claude Tag then asks them to connect an account, and their one-to-one DMs run on it from then on.
- **Group DMs:** they can ask without connecting an account, and the per-person limits don't apply.

## Restrict it to keep use inside your organization

The narrower option is named by plan:

| Plan | Option | Who qualifies |
|---|---|---|
| Team | `Only members of your organization` | Slack users who have connected a Claude account in your organization |
| Enterprise | `Only roles with Claude Tag access` | The same users, provided their role also grants Claude Tag access |

The Team option has a gap: people from another company can sometimes still use Claude Tag in a Slack Connect channel. Setting `How should Claude work in channels with guests` to `Restrict` stops it answering there.